**Does MCP Events guarantee I'll never miss an event if I keep the cursor?**

Not unconditionally. In MCP Events (the Beta extension `io.modelcontextprotocol/events`, which lets a client subscribe to upstream events), a cursor is an opaque position in the event stream that the server defines. Your client stores it and sends it back, without parsing it or building one itself.

Cursors give you at-least-once delivery when two conditions both hold: the upstream system is durable, and your client resumes from the last cursor it received. If either is missing, the guarantee doesn't apply. "At least once" also means the same event may reach you twice, which is why occurrences carry an `eventId` you can deduplicate on.